Enterprise Frontier Safeguards (EFS), once on for a workspace, covers every request that passes through that workspace, and the platform's bucket holds the safety data for those requests. For that reason, a platform serving Claude to end customers must never use the EFS workspace for a customer without EFS. That customer's requests belong in the workspace without EFS.